# Support reply: "I removed a tool and the thread started by itself"

**The report.** A developer using Claude Managed Agents with async tools (beta, header `managed-agents-2026-04-01`) had a primary thread idle with `requires_action`, meaning that calls were waiting for an answer. Two calls waited. The developer updated the agent's tools to remove the custom tool behind one of them. The thread went `running`, then idle again, and a later attempt to use the tool left no event.

**Why the status changed.** Answering the last waiting call is the usual way out of `requires_action`, but other input can move the thread to `running` sooner, while calls still wait. An update that removes a waiting call's tool is one such input. The others are a single answer, an accepted message, and a message from inside the session, such as a subagent's reply. Going idle again with no agent response in between is expected.

**Why the later attempt is invisible.** The session no longer has the tool. When a script or the agent calls a tool that is missing from the session, the call does not run and produces no event. The agent gets an error instead. Do not generalize this to every failed call: a tool of an MCP server that the API couldn't use also fails, yet that call can have events.

**A second cause of missing events.** With async tools, tool calls belong inside scripts. If the agent calls a tool directly, even one that the session has, the outcome is identical: no run, no event, and an error to the agent. Scripts depend on tools as well, because calls are their only path to files, the network, and credentials.